**Q: First time calling Claude from a TypeScript project. Which npm package do I need, and what does the import look like?**

The Claude API TypeScript SDK is published as `@anthropic-ai/sdk`. Install it from your project directory:

```bash
npm install @anthropic-ai/sdk
```

Then bring in the default export, `Anthropic`, which is the client class you construct before making any request:

```typescript
import Anthropic from "@anthropic-ai/sdk";

const client = new Anthropic();
```

Notice that the import has no curly braces, because `Anthropic` is the default export. Once the client exists, you send requests with `client.messages.create`. Constructed with no arguments as above, the client looks for credentials in your environment, so you do not need to put a key in the file.